A 429 response is what a developer gets after hitting a gateway-enforced spend cap, and it persists until an admin raises the cap or the period resets. Two in-CLI warnings come earlier, one after spend passes 75% of the cap and another after 95%. Admins have a different channel, Google Cloud Billing alerts. The developer-facing warnings depend on running Claude Code on Google Cloud together with the Claude apps gateway.